Surviving a restart without losing its place means that a client of MCP Events (Beta, `io.modelcontextprotocol/events`) keeps the newest cursor of every subscription in durable storage, a cursor being its position in the event stream, and resumes from there. Resumption can still leave a hole. Where missing events would matter, the remedy is to call tools and read the authoritative state afresh. The signal that a gap may exist is the flag `truncated: true` from the server.